A written brief often has to become a presentation, and a presentation may need a one-page version. In Claude, that conversion stays within a single conversation: saying "turn this doc into a deck" or "make a one-pager from this deck" produces the new format from the existing one. It works because Claude Docs, Claude Slides and Claude Design operate together. The condition is a paid plan on which the design, deck and doc experiences are enabled, and people on Team or Enterprise also depend on their admin having switched those experiences on.